A thinking block streamed by the Claude Messages API is built from two delta types inside `content_block_delta` events. `thinking_delta` carries the text of the block's `thinking` field, and `signature_delta` arrives just before `content_block_stop`:

```json
{"type": "thinking_delta", "thinking": "I need to find the GCD of 1071 and 462 using the Euclidean algorithm.\n\n1071 = 2 × 462 + 147"}
{"type": "signature_delta", "signature": "EqQBCgIYAhIM1gbcDa9GJwZA2b3hGgxBdjrkzLoky3dl1pkiMOYds..."}
```

The API uses the signature to verify the block's integrity. What text the thinking deltas hold depends on the thinking display setting.